Before executing a tool call that lacks a result, check what follows it in its `assistant` message. If a block marking a switch to another model comes later in that message, leave the call alone: the Claude API skips it, and the application must not run it. Such calls come from output that ended in a refusal before another model took over. The marker to look for is the `fallback` block of Resumable Messages, which is in beta under the `resumption-2026-10-08` header.